**User profiles on Claude Platform: separating end customers' traffic**

A company that builds a product on the Claude API sends every request under its own Anthropic organization, including requests made on behalf of its customers. Those customers are called end customers, and each may be a person or a company. A user profile is the Claude Platform feature that lets Anthropic distinguish one end customer's requests from the company's own traffic and from that of its other customers.

The need comes from how safety enforcement works. Anthropic runs automated safety classifiers over API traffic. When an organization has no user profiles, the most that separates its end customers is `metadata.user_id`, a free-text value. One end customer can then set off an enforcement action that lands on the entire organization.

User profiles give enforcement a narrower target. Consider a platform that serves two companies. It creates one user profile for each and includes the matching ID on each company's requests. If the first company's requests lead to a restriction or a ban, that action can apply to the first company's user profile, and when it does, the second company's requests are unaffected.

The mechanism has two parts. The platform creates a user profile once per end customer, and Anthropic returns an opaque ID beginning with `uprof_`. The ID holds none of the details that the platform supplied. From then on, the platform sends that ID on every request it makes for that end customer.